**Building the Google Cloud address for workspace rate limits**

To look up a workspace's rate limits on Google Cloud (Anthropic managed), assemble the URL from three pieces. Begin with the host `https://claude.googleapis.com`. Add the prefix `/v1/projects/$ANTHROPIC_GOOGLE_CLOUD_PROJECT/locations/global/claudeOrganization/invoke`, which names your project and the `global` location. Finish with the ordinary Claude API path for the workspace:

```
https://claude.googleapis.com/v1/projects/$ANTHROPIC_GOOGLE_CLOUD_PROJECT/locations/global/claudeOrganization/invoke/v1/organizations/workspaces/$WORKSPACE_ID/rate_limits
```

Sending a GET request there runs List Workspace Rate Limits, one of the Claude API's beta organization endpoints.